**My colleague and I are in the same organization. My Claude Code artifact loads for her, but the live data panels are empty. What should she try first?**

Two causes on her side are worth checking. By default, an artifact that fetches data through MCP connectors (Claude Code v2.1.209 or later; Pro, Max, Ultra, Team, and Enterprise plans) uses the viewer's own connections.

First, she may not have connected the connector the page uses. She can add it at claude.ai/customize/connectors and then reload the page.

Second, she may have declined when claude.ai asked for permission. A denial lasts for the rest of that page load, and reloading brings the ask back.

If neither applies, an Owner may have turned off artifact connector calls for the organization, or the page may call tool names the connector doesn't expose.